**In code review I flagged a Java handler that prints "[Error]" on `isSessionError()` and carries on. Surely a Managed Agents error event should throw or break?**

The handler is right as written. A session error event in a Managed Agents stream does not tell you that the session is over, because work can stay open after an error. Record it and continue reading:

```java
for (var event : stream) { // direct iteration needs Java SDK 3.3.0+
    if (event.isSessionError()) {
        System.out.println("\n[Error]"); // no break here
    }
    // other event branches
}
```

Leaving at that point would mean missing whatever the session emits afterwards. In the Anthropic Java SDK, the loop's exits belong on `isSessionStatusTerminated()` and on an idle event whose stop reason is not `requires_action`.